Maintainers of an open-source web framework let Claude write commit messages, and they keep rewriting them by hand to match the project's convention.

An Agent Skill, with instructions in a `SKILL.md` file that Claude reads when relevant, can teach the format through the examples pattern: several input/output pairs followed by a one-line style rule. Two pairs look like this:

````markdown
## Commit message format

Generate commit messages following these examples:

**Example 1:**
Input: Added user authentication with JWT tokens
Output:
```
feat(auth): implement JWT-based authentication

Add login endpoint and token validation middleware
```

**Example 2:**
Input: Fixed bug where dates displayed incorrectly in reports
Output:
```
fix(reports): correct date formatting in timezone conversion

Use UTC timestamps consistently across report generation
```

Follow this style: type(scope): brief description, then detailed explanation.
````

The pairs show the style and the amount of detail wanted in the summary and the body. The final line states the general rule that the pairs share.